**The `client_credentials` request to Okta, field by field**

`client_credentials` is the OAuth 2.0 grant that an Okta service application uses to get its identity token for Workload Identity Federation to the Claude API. The request is a form-data POST to `{OKTA_ISSUER}/v1/token`, where `OKTA_ISSUER` is the issuer URL of a custom authorization server. It carries four fields:

- `grant_type`: `client_credentials`
- `scope`: a scope granted to the app, such as `anthropic.access`
- `client_assertion_type`: `urn:ietf:params:oauth:client-assertion-type:jwt-bearer`
- `client_assertion`: an RFC 7523 JWT signed with the Okta app's private key

Okta answers with JSON, and the `access_token` field holds the JWT that goes to the Anthropic SDK.